**The `type` field of the text editor tool definition**

The `type` field in a Messages API tool definition identifies the Anthropic-defined text editor tool, which lets Claude view, create and edit files. For Claude 4 and later models its value is `text_editor_20250728`. It sits beside the tool's `name`, `str_replace_based_edit_tool`, as in this Python SDK request:

```python
client = anthropic.Anthropic()

response = client.messages.create(
    model="claude-opus-5-6",
    max_tokens=1024,
    tools=[{"type": "text_editor_20250728", "name": "str_replace_based_edit_tool"}],
    messages=[{"role": "user", "content": "Add docstrings to primes.py."}],
)
```